Code with Claude, the developer conference run by Anthropic, was the subject of an announcement dated March 18, 2026. In it, Anthropic said the conference would expand to three cities in spring 2026. The three named locations were San Francisco, London and Tokyo, as reflected in the announcement's title, "Code with Claude comes to San Francisco, London, and Tokyo".